`AnalyticsSkillActivity` is the object in the Claude organization Analytics API that holds per-skill activity data for a given day. The API also defines product-specific objects, each covering a single skill on a given day. `AnalyticsSkillChatMetrics` holds Claude.ai activity metrics, `AnalyticsSkillClaudeCodeMetrics` holds Claude Code activity metrics, and `AnalyticsSkillCoworkMetrics` holds Cowork activity metrics.